**Q: A teammate says refusals are free with server-side fallback on the Claude API. Another says every refusal is charged. Who's right?**

Neither of them. In this beta feature, which retries a refused request on another model, the timing of the decline decides the outcome.

* **The model declined partway through its output.** That attempt is always billed, at the prices of the model that ran it.
* **The model declined before producing any output.** That attempt is billed only when the refusal falls in one of the billed categories.

A refusal that comes after some text has been written therefore costs money every time, while an immediate refusal depends on its category. The category appears in `trigger.category` on the `fallback` block that follows the declined attempt.